**How to Write One Entry in a Competency Question Bank**

These steps follow the interview guide reference in job-post-builder, a skill in Anthropic's small-business plugin. The Competency Question Bank is the part of the guide that holds the questions for each competency being evaluated.

**Step 1: Head the entry.** Write the competency's name, then add one sentence labeled "What we're evaluating" that describes what good looks like.

**Step 2: Draft 4–6 behavioral questions.** The reference offers three stems to complete with details from the role:

- "Tell me about a time you..." followed by a specific situation relevant to the competency
- "Describe a moment when you had to..." followed by a challenge
- "Walk me through how you..." followed by a process or decision relevant to the role

Behavioral questions are useful, according to the reference, because they surface real evidence and not hypotheticals. Situational questions, which open with "What would you do if...", are fine for roles where the candidate has no prior experience in that specific domain.

**Step 3: Add 2–3 follow-up probes.** A probe takes an answer deeper. The reference lists four, any of which an interviewer can use:

- "What was the outcome?"
- "What would you do differently?"
- "Who else was involved and what was your specific role?"
- "What was the hardest part?"

**Step 4: Edit the draft.** Remove leading questions. The reference's example of one to avoid is "We value collaboration — how collaborative are you?" Then check that each item asks one question at a time, and separate any item that bundles two questions into one.